**Q: Cache misses on nearly every request since we added client-side cleanup of tool results. Our Claude model has no preserved-thinking check, so why the penalty?**

The missing check means pruning is allowed, but the prompt cache still notices changed history. If your cleanup touches earlier messages on each turn, each turn is a new miss.

Prune at natural boundaries instead, such as the end of a work phase, collapsing the bulky tool results to one-line extracts all at once. Between prunes, keep the message array byte-identical. Each prune then costs a single cold cache miss on the Claude API. This advice holds only for models without the check. On models that run it, the same prune invalidates every later thinking block.